A bowling alley's league-recap tool holds scores in a little `GameScore` type, which the developer defined right under the `using` lines, above the code that creates the `AnthropicClient`. The build fails with CS8803, the error saying that top-level statements must precede type declarations.

Programs that use the Anthropic C# SDK from a top-level-statement `Program.cs` hit this whenever a `record`, `class` or `struct` appears too early. Such definitions belong after the last top-level statement, at the end of the file:

```csharp
using System;
using Anthropic;
using Anthropic.Models.Messages;

var client = new AnthropicClient();
var game = new GameScore("Gutter Gang", 612);

var message = await client.Messages.Create(new MessageCreateParams
{
    Model = "claude-opus-5-6",
    MaxTokens = 1024,
    Messages = [ new UserMessageParam { Content = $"Recap: {game.Team} scored {game.Pins}." } ],
});
Console.WriteLine(message);

record GameScore(string Team, int Pins);
```

Moving the record to the bottom is the whole fix; the Claude request stays unchanged.